**Matching rules for `redirect_uri` in Claude Platform OAuth**

The `redirect_uri` parameter names the address where `auth.claude.com` sends the browser after a person approves a request in Claude Platform OAuth (beta). Its value must be identical to a URI registered on the app, and each app can register up to 10. Prefixes and wildcards don't match. A single exception exists for local development: a URI registered with an asterisk as its port, such as `http://localhost:*/callback`, matches every port.